**Q: What does the feature comparison table in the competitive-brief skill look like?**

The competitive-brief skill in Anthropic's product-management plugin provides this comparison matrix template:

```
| Capability Area | Our Product | Competitor A | Competitor B |
|---|---|---|---|
| [Area 1] | | | |
|   [Feature 1] | Strong | Adequate | Absent |
|   [Feature 2] | Adequate | Strong | Weak |
| [Area 2] | | | |
|   [Feature 3] | Strong | Strong | Adequate |
```

The first column, Capability Area, holds the functional categories of features, with individual features listed as rows beneath each one. Our Product comes next, followed by one column per competitor. In a feature row, every cell carries a rating such as Strong, Adequate, Weak or Absent, while the area rows act as headings and stay blank.